A technical writer keeps her team's review instructions as a plain Markdown file that opens straight with a heading, stored in a folder called `review-stuff`. She has been asked to publish it through the company's Model Context Protocol (MCP) server so that assistants can find it.

The MCP Skills extension (`io.modelcontextprotocol/skills`) fits, since it lets servers expose workflow instructions as skills, which are directories containing a `SKILL.md` file. Two rules affect her file. It must begin with YAML frontmatter containing `name` and `description`. The last segment of its parent directory's path must also match `name`.

If she names the skill `code-review`, the folder becomes `code-review` and the file is served at `skill://code-review/SKILL.md`:

```markdown
---
name: code-review
description: Review code using the team's checklist.
---

# Code review

Read `references/checklist.md`, then review the diff.
```